Self-reflection with AI guidance is the stage of Claude Academy's "AI in career planning" exercise (AI Fluency for Students course) in which the AI asks the questions. The student has Claude or another AI ask what energizes versus drains them in current activities, and which trade-offs they will make, such as salary vs. flexibility or stability vs. growth. The questions also cover their values and how careers might align with them, their definition of success beyond job titles, and skills they enjoy using versus just happen to have.